The "Quick Probes" in the Video SDK iOS runbook of the partner-built Zoom plugin, in Anthropic's knowledge-work-plugins repository, are three checks for a Zoom Video SDK iOS integration:

- Token issuance and the join flow succeed once end-to-end.
- Audio/video publish-subscribe operations complete with the expected callbacks.
- Leave/rejoin works without leaked listener or stream state.